**Fewer events than expected around a budget pause**

Two events that a client might expect don't come while dynamic workflow runs in Claude Managed Agents (beta) sit paused at the budget. Send an interrupt, and no additional `workflow_run.status_idle` follows; the runs were paused before it, and none of them ends. Let a paused run end, and no `status_running` appears on the way out. A list of paused runs maintained only from idle and running events would keep a finished run on it, so remove the entry on `workflow_run.status_ended` too.